**Path forms in srt filesystem settings**

Anthropic Sandbox Runtime (srt) accepts three ways of spelling a location in its filesystem configuration, and they work on every platform it supports. An absolute path such as `/home/user/.ssh` names a fixed place. A relative path such as `./src` is taken from the current working directory. A `~` expands to the home directory of the user.

```json
{
  "filesystem": {
    "denyRead": ["/home/user/.ssh"],
    "allowWrite": ["./src"],
    "denyWrite": ["~/sensitive-folder"]
  }
}
```